Kwame, a site reliability engineer, has set `ANTHROPIC_BASE_URL` and a developer key in his terminal so that Claude Code talks to his company's LLM gateway, the service that forwards requests to the model provider. He got a reply from Claude Code, yet his log search for URLs ending exactly in `/v1/messages` came back empty, and he suspects the traffic went elsewhere.

The end-to-end test is a one-shot prompt:

```bash
claude -p "Reply with one word: connected"
```

It passes when two things are true: the prompt returns a response, and the gateway's log shows a `POST` to the `/v1/messages` path with status `200`. Kwame's search was probably too strict. Claude Code appends a query string such as `?beta=true`, so he should match on the path, not on the full URL.